A build engineer named Hana was scripting checks for an MCP (Model Context Protocol) server. Her script assembled the MCP Inspector command piece by piece and appended `--cli` at the very end, after the server command. The launcher never switched to the command-line client.

Position matters for the `mcp-inspector` launcher. Its own flags, such as the mode flags `--web`, `--cli`, and `--tui`, must come first. The launcher stops parsing at the first argument it does not own and forwards everything from that point on, unchanged, to the selected client. In Hana's command, parsing ended at `node`, so the trailing `--cli` was handed to the default web client as an ordinary argument.

```bash
# --cli arrives too late to select the client
mcp-inspector node build/index.js --cli

# --cli is read by the launcher
mcp-inspector --cli node build/index.js --method tools/list
```